Andrew Crowder, Vice President of Engineering at Carta Healthcare, spoke about the company's future with Anthropic in a Claude customer case study. "We are excited to grow both our usage of Anthropic's models," Crowder said. He added: "We also look forward to expanding our technical relationship as we explore new possibilities with Claude." Carta Healthcare uses Claude as the AI engine of Lighthouse, its platform for extracting clinical registry answers from medical records.